Fetching a tunnel token, producing a CA with a server certificate, and registering that CA with Anthropic can all happen inside the cluster when you install Claude Platform MCP tunnels (research preview) with Helm. A setup component in the chart performs these steps and writes everything to a Secret, which means no secrets pass through anyone's hands. It proves its identity with the projected ServiceAccount token of the cluster, exchanged via Workload Identity Federation under a rule scoped to `workspace:manage_tunnels`. This recommended arrangement is called programmatic access.